**Q: Part of my long Claude Code conversation is old debugging chatter that no longer matters. Can I condense just that stretch instead of wiping the whole session?**

Yes, the rewind menu can do that. In a local terminal session of Claude Code, open it by running `/rewind` or by pressing `Esc` twice while the prompt is empty. Its main job is rolling the code, the conversation, or both back to an earlier prompt, but the same menu can also summarize part of the conversation when that part has gone stale. That fits your case better than `/clear`, which starts over completely.